**After resuming a session with the TypeScript Agent SDK, I got task notifications marked `unfinished_at_resume`. What does that mean, and can I tell which kind of task each one was?**

That value of `reason` on `SDKTaskNotificationMessage` means the resumed transcript holds no record of how the task ended, so the resumed Claude Code process closed the task left by the earlier process. Expect `status` to be either `"stopped"` or `"failed"`.

With this reason, `task_type` identifies the kind of task:

- `"local_agent"` is a subagent.
- `"local_workflow"` is a workflow.
- No `task_type` at all means a Bash command or a Monitor watch.

Those last two look the same through this field. You need Agent SDK v0.3.337 or later for `unfinished_at_resume`, although `reason` itself requires only v0.3.273.